**MCP Dynamic Client Registration: deprecation and migration**

Dynamic Client Registration is a Deprecated feature of the Model Context Protocol (MCP) specification, which means that it is still specified but scheduled for removal. PR #2858 deprecated it in specification revision 2026-07-28. Its earliest removal is the first revision released on or after 2027-07-28; that value marks eligibility, and the removal itself may follow later. The migration path from Dynamic Client Registration is Client ID Metadata Documents.